**Renaming block accessors on Java message content for SDK v3 (Claude API)**

Java code that handles a Claude API message's content as blocks called a small family of methods on the v2 content class: `ofBlockParams`, `blockParams()`, `isBlockParams()`, and `asBlockParams()`, plus the visitor method `visitBlockParams`. All five are renamed in v3, the SDK version for API version `2026-10-21`, and one rule covers them. Find the `BlockParams` part of the name, which reads `BetaContentBlockParams` in beta code, and change it to `ContentBlockParams`. A visitor's `visitBlockParams` therefore becomes `visitContentBlockParams`.